**Need a working PHP snippet: sales email in, typed object out, using Claude Opus 5.6.**

JSON outputs, the structured-outputs feature that fixes the format of Claude's response, take a model class in the Claude PHP SDK. Define the class, pass its name in `outputConfig`, then call `parsedOutput()`:

```php
use Anthropic\Lib\Concerns\StructuredOutputModelTrait;
use Anthropic\Lib\Contracts\StructuredOutputModel;

$client = new Client();

class ContactInfo implements StructuredOutputModel
{
    use StructuredOutputModelTrait;

    public string $name;
    public string $email;
    public string $plan_interest;
    public bool $demo_requested;
}

$message = $client->messages->create(
    maxTokens: 1024,
    messages: [
        ['role' => 'user', 'content' => 'Extract the key information from this email: ' . $emailText],
    ],
    model: 'claude-opus-5-6',
    outputConfig: ['format' => ContactInfo::class],
);

$contact = $message->parsedOutput();
if ($contact instanceof ContactInfo) {
    var_dump($contact);
}
```

`$emailText` holds your email body. Keep the `instanceof` guard, since `parsedOutput()` gives a typed instance only on success and returns `null` or an error array if parsing fails.